To see the data behind the Code Modernization plugin's live progress pane (early access), print the reading it draws from:

```
/modernize-panel json
```

Bringing the pane up or putting it away from the keyboard uses the same command with `open` or `close`, which flips the switch that the **show pane** and **hide** buttons also control. Recording an approval is a separate job: the brief's approval block is signed with `/modernize-sign [name, role]`.